**I split a 60 MB job into two Claude Messages API requests because of the size cap. Is that workaround still needed?**

Not for request size on the first-party Claude API. On October 28, 2026, the maximum request size rose from 32 MB to 128 MB, so a 60 MB request now fits under it. The increase covered both the Messages API and the Token Counting API, which means a token count on that same payload also fits.

The change was announced for the first-party Claude API. If some of your traffic goes through another platform, such as Amazon Bedrock or Claude in Microsoft Foundry, check that platform's limit before you remove the splitting code there.